A logistics dashboard calls Claude Models on Google Cloud (Anthropic managed) to explain delivery delays, and the new project's requests come back with a 403. On this platform, Google Cloud checks each request before forwarding it to Anthropic, so the developer works through three checks:

1. Confirm that `claude.googleapis.com` is enabled on the project.
2. Confirm that the caller's IAM role, the Google Cloud role that grants its permissions, allows the request.
3. Read the message. If it says `Permission 'UNKNOWN' denied`, check the request's path.

The third case can waste time, because it reads like a missing permission. It means that Google Cloud doesn't offer the route being called, and no IAM role fixes that. A developer who sees `Permission 'UNKNOWN' denied` should stop granting the dashboard broader roles and examine the path in the request.